Before handing a Claude `Message` to other parts of a Java application, a developer may want every property checked against its expected type in one place. The Anthropic Java SDK skips that full check by default and reports a mismatch only on direct access to the property. The upfront check on a single response object is `validate()`.

```java
MessageCreateParams params = MessageCreateParams.builder()
    .maxTokens(1024L)
    .addUserMessage("Hello, Claude")
    .model(Model.CLAUDE_OPUS_5_6)
    .build();

Message message = client.messages().create(params).validate();
```